`hooks/register.ts` is the module of the Code Modernization plugin's early-access live progress pane. It binds the engine at `session.start` and wires the hooks, and everything it calls is a plain function under `hooks/`.

```sh
claude plugin test .
tsc -p .
```

The first command runs the tests in `tests/`: parsers, layout, estates in eight stacks, and the hooks through the engine's own `$`. The second typechecks them against the declaration file that `/plugin-types` writes into `.claude/types/`.